# Worked example: removing a Skill on Google Cloud (Anthropic managed)

A developer reaches Claude through Google Cloud, Anthropic managed, and wants to delete a Skill whose ID is `skill_01JAbcdefghijklmnopqrstuvw`. The operation is the Claude API's Delete Skill endpoint, `DELETE /v1/skills/{skill_id}`.

She starts with the identifier. The endpoint has one path parameter, the string `skill_id`, which is the skill's unique identifier. She copies the value exactly and does not validate its shape, because the format and length of skill IDs may change over time.

```bash
SKILL_ID=skill_01JAbcdefghijklmnopqrstuvw
```

Next she builds the URL. On this platform the host is `claude.googleapis.com`, and the endpoint's path comes after a prefix holding her project, the location `global`, her workspace ID and the segment `invoke`. For authentication she lets gcloud print an access token and passes it as a bearer token.

```bash
curl https://claude.googleapis.com/v1/projects/$ANTHROPIC_GOOGLE_CLOUD_PROJECT/locations/global/workspaces/$ANTHROPIC_GOOGLE_CLOUD_WORKSPACE_ID/invoke/v1/skills/$SKILL_ID \
    -X DELETE \
    -H 'anthropic-version: 2026-10-21' \
    -H "Authorization: Bearer $(gcloud auth application-default print-access-token)"
```

The endpoint accepts two optional string headers, `anthropic-version` and `anthropic-workspace-id`. This request sends the first, while the workspace ID travels in the URL.

The call succeeds, and the `DeletedSkill` object that comes back shows her Skill's ID twice, under `skill_id` and under `id`. She records the value from `skill_id`. The `id` field is deprecated in favor of `skill_id`, and it always holds the same value.